Verifying a Claude Code mod automatically means triggering the events its hooks listen for and asserting on the outcome. Put that code in a TypeScript file like `first-mod/tests/first-mod.test.ts`. Every test gets a name and an async callback that receives `$` and `on`. The two helpers it relies on, `test` and `expect`, come from `'claude-code/testing'`:

```typescript
import { expect, test } from 'claude-code/testing'

test('/tally reports the tool calls the mod has seen', async ($, on) => { ... })
```